**Q: I rushed the demand intake and skipped the questions about leverage. I believe I can still get a draft out of `/demand-draft`, just a flagged one. Correct?**

Correct. If the intake has `strategic_block: skipped` or `partial`, the `demand-draft` skill in Anthropic's litigation-legal plugin prompts the user before the pre-draft checklist. The strategic block covers leverage, BATNA, tone and privilege filters. One option is to pause and complete it:

```
/demand-intake [slug] --resume-strategic
```

The other is to proceed anyway. That produces a usable letter, but the strategic sections will be generic, and every section that depends on a skipped question gets an inline `[SME VERIFY: [specific question]]` flag.